To produce a Zoom Meeting SDK signature on a Node.js server, a developer assembles a payload holding `sdkKey`, `mn`, `role`, `iat`, `exp` and `tokenExp`, then signs it with the SDK Secret. The signing call comes from the `jsonwebtoken` package and specifies `HS256`:

```javascript
const jwt = require('jsonwebtoken');

jwt.sign(payload, sdkSecret, { algorithm: 'HS256' });
```

The Zoom plugin's Meeting SDK authorization reference wraps both steps in one function that takes the key, secret, meeting number and role, named `generateSignature(sdkKey, sdkSecret, meetingNumber, role)`.